**Delete File on Microsoft Foundry**

On Microsoft Foundry, the Claude API's Delete File endpoint (beta API reference) lives under the Foundry resource's host, at the path `/anthropic/v1/files/$FILE_ID`. The request authenticates with an `api-key` header:

```bash
curl https://$ANTHROPIC_FOUNDRY_RESOURCE.services.ai.azure.com/anthropic/v1/files/$FILE_ID \
    -X DELETE \
    -H 'anthropic-version: 2026-10-21' \
    -H "api-key: $ANTHROPIC_FOUNDRY_API_KEY"
```

`$ANTHROPIC_FOUNDRY_RESOURCE` forms the start of the hostname, `$FILE_ID` identifies the file to delete, and `$ANTHROPIC_FOUNDRY_API_KEY` supplies the key.